`BetaManagedAgentsAgentToolset20260401Params`, given a `defaultConfig:` and a `configs:` list, describes a complete toolset for a Claude Managed Agents agent in PHP SDK 1.0.0+. The entry below sets `auto` permissions and removes web access. Because `auto` lets a tool call pause for approval, the session's event loop has to answer it, using `deny` when unattended and never `allow` for every call.

```php
use Anthropic\Beta\Agents\BetaManagedAgentsAgentToolset20260401Params;
use Anthropic\Beta\Agents\BetaManagedAgentsAgentToolsetDefaultConfigParams;
use Anthropic\Beta\Agents\BetaManagedAgentsAutoPolicy;
use Anthropic\Beta\Agents\BetaManagedAgentsWebFetchToolConfigParams;
use Anthropic\Beta\Agents\BetaManagedAgentsWebSearchToolConfigParams;

$toolset = BetaManagedAgentsAgentToolset20260401Params::with(
    defaultConfig: BetaManagedAgentsAgentToolsetDefaultConfigParams::with(
        permissionPolicy: BetaManagedAgentsAutoPolicy::with(),
    ),
    configs: [
        BetaManagedAgentsWebFetchToolConfigParams::with(enabled: false),
        BetaManagedAgentsWebSearchToolConfigParams::with(enabled: false),
    ],
);
```